An auction house catalogs lots whose age is given either as a year or as a phrase like "late Victorian". Its existing schema expresses the choice with `oneOf` and uses `not` to forbid the word "unknown". The Claude API answers with a 400 error.

Both keywords are unsupported in structured outputs, the feature that keeps Claude's JSON in line with a schema. Of the keywords that combine schemas, `anyOf` and `allOf` are supported, each with some excluded uses, while `oneOf` and `not` return a 400 error. The age field switches to `anyOf`, the replacement for `oneOf`:

```json
{
  "anyOf": [
    { "type": "integer" },
    { "type": "string" }
  ]
}
```

The `not` clause has to be deleted, and the catalog code can screen for "unknown" after the reply arrives. On Claude 5.5 and earlier models, some rules and limits differ.